**Inbox and outbox: the two ends of an always-on agent**

In the custom build described by Anthropic's guide "Building always-on agents", two parallel structures bracket each run, or period of agent work.

| | Event inbox | Outbox |
|---|---|---|
| Holds | Events ready to start a run | Outgoing messages until delivered |
| Lives in | A durable list, usually a database table | A separate database table |
| Served by | A worker | A dispatcher |

A user message, a webhook or a timer puts an event in the inbox. The worker picks it up and wakes the agent in a new or existing session, the transcript of messages and tool calls. The agent then reads its memory, takes actions within its permissions, updates memory with what it learned, and pushes a row to the outbox. The dispatcher, usually a background service, reads pending messages, decides what to deliver, and sends them. The user receives the outcome rather than a live stream of every step.

A deferred tool call can involve both ends. The pattern appears in Claude Code, where a hook can defer a tool call until the user gives more input, and it suits always-on agents that need approval or clarification before acting. Deferring ends the run and saves the session mid-call. The request can go through the outbox or be shown directly in the interface, and an interactive card built with MCP Apps is one way to show it. The user's answer lands in the inbox as an event, which starts a new run that resumes the saved session with that input. The worker is free to handle other events while it waits, so a pending request does not block the agent.